Between 20 and 50 simple cases is a great starting size for a model eval; hundreds are not required at the outset. One worked example sits at the top of that range, with 30 typical project reports, 10 multi-project reports and 10 reports lacking a risk section, for 50 in total. Both unusual kinds are included because they arrive often enough to need coverage. This is the set that Claude Academy designs for Meridian, its fictional consultancy.